**Access request thread: usage data on Claude Models on Google Cloud (Anthropic managed)**

**Analyst:** I need historical token usage and cost for our Claude workloads, pulled by a script. Please issue me an Admin API key for the legacy Usage and Cost API.

**Cloud administrator:** An Admin API key is the wrong credential on our platform. On Claude Models on Google Cloud (Anthropic managed), the call is authenticated with Google Cloud credentials and goes through the organization-level base URL. What you need is an IAM role, and among the predefined roles only `roles/claude.admin` allows this call.

**Analyst:** Understood. With that role, can I use both endpoints? I planned on `/v1/organizations/usage_report/messages` for usage and `/v1/organizations/cost_report` for cost.

**Cloud administrator:** Those are the two endpoints that make up the legacy API. Both are Admin API endpoints, which is why you expected to need an Admin API key. Here, though, only the usage one is available. For cost you have two routes: the Usage and Cost Analytics API, which is in beta, or the **Cost** page in the Claude Console.

**Analyst:** Could I skip the script and read everything in the Console?

**Cloud administrator:** The API's data is similar to what the Console's Usage page (`platform.claude.com/spending/api-usage`) and Cost page (`platform.claude.com/spending/cost`) show. The difference is that the API is programmatic and granular, so it supports deeper analysis than the Console.

**Analyst:** Our sister team runs on Claude Platform on AWS. Can they reuse my legacy usage script?

**Cloud administrator:** They shouldn't. Claude Platform on AWS should use the Usage and Cost Analytics API in place of the Usage and Cost API.